**I'm building one dashboard of Claude spend for every organization under our parent. How do I get a credential at the parent level?**

Ask a parent organization owner or admin to create a `read:analytics` key on admin.claude.com. They open the API keys page under **Identity and access** (https://admin.claude.com/api-keys), click **Create key**, give the key a name, and select the `read:analytics` scope. That key reports usage and cost across the parent organization.

Two conditions apply. A parent-level `read:analytics` key is available only with Centralized Management, and the parent organization needs at least one organization on the Claude Enterprise plan. Your dashboard sends the key as `Authorization: Bearer <credential>` or in the `x-api-key` header.